At a property management company, tenant request tools reach Claude through a Claude Enterprise MCP tunnel. The install lost its certificate authority (CA), setup added another, and the new certificate is now served. The engineer still needs to know that the CA in storage is the same one that appeared on the tunnel.

Fingerprints settle it. Print the install's CA fingerprint and have an Owner (Owner or Primary Owner) compare it with the CA that setup added, listed under **Certificates** on the tunnel's page at **Organization settings > Tunnels** in claude.ai.

If the two differ, revoke nothing and replace the CA that setup created. A match lets the switch proceed toward a tool call test. Tunnels in research preview in claude.ai follow this only on release 3.0.0 or later.